# Specifying a tool before it is built: the single-agent-loop-kit template

Anthropic's single-agent-loop-kit is a GitHub starter kit for moving a multi-agent system, meaning a router or orchestrator in front of specialist subagents, toward one agent loop that loads skills and tools on demand. It is a reference implementation that is not maintained and does not accept contributions. One stage of its method, called Fold, turns each remaining subagent into a skill and tools in the main agent, one at a time, and compares the results.

For those tools the kit provides `skill/templates/tool_spec.md`, a template to be filled in before any of the tool's code is written. Its heading holds a placeholder for the tool's name:

```markdown
# Tool: `verb_noun`
```

The template's opening instruction sets the size of a tool: "One tool per thing the user wants done, not one per API." A single tool can therefore sit on top of several APIs, and its spec lists the APIs it wraps in the order they are called.

Eight fields follow the heading:

1. What the user wants when the tool gets called
2. The description the agent sees
3. Inputs, in a table with columns for name, type and notes
4. APIs it wraps
5. Preconditions checked inside the tool, each with the message returned on failure
6. Returns
7. Whether it changes something
8. Replaces

The last field connects the spec to the migration. Under "Replaces", the author names the subagent tools or prompt rules that the new tool makes unnecessary, so the spec records what the tool supersedes as well as what it adds.